Users of an agent product expect a sidebar of past conversations. With the Claude Agent SDK, that sidebar can draw on the session transcripts the SDK keeps on disk, so no custom parser has to be written. Sessions can be listed page by page with branch, title and last-modified details, replayed without starting the agent, and renamed, tagged or filtered. Any point in a session can be branched, and the branch continues as a live `query()` call. The Claude Cookbooks teach this in recipe 05, "Building a Session Browser" (`05_Building_a_session_browser.ipynb`, code in `session_browser_demo/`).